Finding out why an order hasn't shipped, which purchase orders have gone past their expected delivery date, or how many units of a SKU (stock keeping unit) each warehouse holds and how many are already allocated means looking at a merchant's business records. Claude can answer such order, purchasing and inventory questions from the records themselves when it is linked to the e-commerce ERP Fulfil. These three examples appear in the Claude marketplace listing for the Fulfil connector.